**Allow direct messages** is the Claude Tag toggle that decides whether Slack members can message Claude in a one-to-one DM or a group DM. It is on by default, and changing it requires the Owner role in the Claude organization. With the toggle off, members reach Claude only in channels, and no DM from a member without a Claude account bills to the organization.